**The `volumes` list of `mcp-proxy`**

The `volumes` list for `mcp-proxy`, the proxy in a Docker Compose MCP tunnel for Claude Enterprise, has exactly three bind mounts, each for one file:

| Host file | Path in the container |
| --- | --- |
| `./config/mcp-proxy.yaml` | `/etc/mcp-gateway/config.yaml` |
| `./data/tls.crt` | `/data/tls.crt` |
| `./data/tls.key` | `/data/tls.key` |

Nothing else is mounted, because the proxy must not read the certificate authority (CA) key or the tunnel's connect token.